A gym-class scheduling service ran a trial sign-up from its public connector listing, and the connection broke halfway through. The team's first idea was to limit the sign-up offer to a few staff members until a patch shipped.

That isn't possible with sign-up from your connector, part of the Signing in with Claude beta. Once Anthropic turns on the **Continue with Claude** dialog box for a listing, it can't be restricted to testers. When the test from the listing fails, the developer should ask Anthropic support to turn off the dialog box while the cause is fixed. Turning it off takes about 2 hours. Meanwhile, the connector's test page on claude.ai displays the dialog box at each click of **Connect** or **Test again**, which gives the scheduling team a place to check the repair.